**`span.model_request_end` and `session.status_idle` in a preview loop**

`span.model_request_end` tells a Claude Managed Agents (beta) client that no more event deltas, the incremental text fragments, are coming for that model request. Any preview whose buffered `agent.message` never arrived should be closed at this point. `session.status_idle` plays a separate role: the session-level read loop exits on it. In this Python SDK fragment, `previews` is the map of open previews.

```python
match event.type:
    case "span.model_request_end":
        previews.clear()
    case "session.status_idle":
        break
```